The scored comparison table produced by the `trade-study-report` skill of Claude for Manufacturing lays out options × criteria, weighted and ranked, with every score cited to its source. Beside the raw score, each cell shows its contribution, meaning normalized score × weight, so a reader can see where a total came from without a calculator. An explicit rank column gives the order instead of leaving it to be inferred from the totals.